**Empty `updated_fields`, `hosts`, or `methods` in a Claude Tag event**

A Claude Tag credential event or rule event in the Activity Feed can arrive with its IDs intact while fields like `updated_fields`, `hosts`, and `methods` hold nothing. In the following situation, that emptiness reveals nothing about what was edited on the Bundle's credential or domain entry. Details are withheld regardless of the change when your organization uses a customer-managed encryption key, and also when it couldn't be checked for one. Claude Enterprise organizations alone have access to the beta Claude Tag API.